Aging analysis and historical loss rates are the basis for adjusting the allowance for credit losses at period end, an entry known as the bad debt provision. Obsolete, slow-moving or impaired inventory calls for a different entry, a write-down recorded as an inventory adjustment. Both appear among the common period-end adjustments in `financial-statements`, a skill that Anthropic publishes in the finance plugin of its knowledge-work-plugins GitHub repository.